`api_error` is the error type that the Claude API attaches to HTTP status 500. It signals an Anthropic service issue, with two possible causes: a temporary problem in the service, or a bug in how the API processed the call. Status 500 belongs to the retryable errors. The fix is to send the request again with exponential backoff, increasing the wait between successive attempts.